The sprint plan for a museum audio-guide backend lists three tasks for moving off its static Claude API key: tell Anthropic which identity provider to trust, write code that trades the Okta token for API access, and build a timer that renews it before expiry.

Only the first task belongs to the team. Workload Identity Federation, which launched on May 4, 2026, authenticated workloads to the Claude API with short-lived OIDC tokens from the developer's own identity provider, and Okta was among those named. It divided the work in two:

- **The developer** configured issuers and federation rules in the Claude Console.
- **The SDK** handled token exchange and token refresh automatically.

The team keeps the Console configuration on the board and removes the exchange code and the renewal timer, since the Claude client SDK performs both jobs.